**PHP dev. Need to know whether deleting a channel from Claude Tag would switch Claude back on there. Which call?**

Call List Slack Workspaces with inherited values included, then find the channel's workspace. The parameter is `include_inherited` set to `true`; PHP and Java name it `includeInherited`, while C# and Go use `IncludeInherited`. Read the workspace's `enabled` setting. If it is `true`, removal would turn Claude back on, because a removed channel has no settings of its own and inherits the value. Keep the channel in that case if Claude must stay off.

The check isn't enough for a channel shared across an Enterprise Grid. Keep such a channel and limit Claude in it instead. The Claude Tag API is in beta, for Claude Enterprise organizations only.